**Splitting an eval for hill-climbing a Claude-powered app**

Hill-climbing means improving an app built on the Claude API in rounds against a fixed eval: run it, read failures, change something, run again. An analyzer reads transcripts each round and proposes the changes. By design it fixes the cases it sees, so the reported score has to come from cases it never read.

The default arrangement has two parts. *Train* is the set of cases whose transcripts the analyzer reads every round. *Test* is everything left over. Both are scored in each round, but the analyzer never opens a test transcript. The test score decides which round wins, and it is the headline number.

Cases are assigned at random, stratified by each case's first tag, `tags[0]`. Baseline score must play no part in the assignment.

Train does need failures in it, enough to reveal a pattern, which means somewhere from a handful to a couple dozen. The way to get them is to make train large enough that a random draw contains them. Hand-picking the worst cases is the wrong route. Nothing stops the analyzer from concentrating on the failing cases inside a randomly drawn train set.

One check follows the baseline, which is the run of the unmodified app over the full set. Compare the mean score on train with the mean score on test. They should agree within noise. If they differ by more than that, draw the split again before round 1 begins.